Two cofounders of a logistics startup disagree about tooling. One likes short terminal commands, and the other wants the same steps inside their Python backend later. They worry that choosing one path now means relearning everything.

According to the Claude Managed Agents API reference in Anthropic's launch-your-agent skill, they need not choose. Claude Managed Agents has two equivalent surfaces, the `ant` command-line tool and plain curl. The CLI is installed with Homebrew:

```bash
brew install anthropics/tap/ant
```

The Python and TypeScript SDKs mirror these surfaces exactly, following the pattern `client.beta.<resource>.<verb>`. The terminal user can create an agent with `ant beta:agents create` or with a curl request to `/v1/agents`, and the backend developer reaches the same resources and verbs through the SDK pattern.